An application that sends a large number of requests to Claude Platform and cares about latency calls for the fastest current Claude model. Prices for that model start at $0.10 per million input tokens and at $0.50 per million output tokens. The model made for this high-volume, latency-sensitive work is Claude Haiku 5.5, which a request names with the ID `claude-haiku-5-5`.